A batch, in the Claude API's browser use tool (`browser_toolset_20260801`), is a set of browser calls made in one turn, and it has two rules for the `browser_state` block that reports tabs and side effects. First, the block describing a change goes on the result of the exact call during which the change occurred. Second, every successful result of a tab-management member (`new_tab`, `switch_tab`, `close_tab` or `list_tabs`) needs a block of its own. The second rule holds even when an earlier result in that turn already reported the same state.